Deciding whether a surprising eval result reveals something about the model or merely a bug in the eval takes more than a final score. It takes the raw transcript for each task, with all messages, tool calls, tool results and errors. Keeping what the grader received and returned next to the pass/fail outcome also allows spot checks of failures with no re-run. The eval-audit-and-sweep skill from Anthropic's "Picking the Right Model" workshop ranks saving these full per-task trajectories above every other habit for making an eval debuggable, in its Phase 1 audit checklist.